**Where did these savings figures come from?**

Before changing how long a pet-adoption matcher stores its shelter listings between messages, the product owner asks the developer two things: what workload the published numbers describe, and whether matches could get worse.

For prompt caching on the Claude API, Anthropic compared the 5-minute default with the 1-hour duration on a small agent that triages bug reports. Pauses were inserted before some turns to imitate a person taking time to respond. Anthropic also measured keep-alive requests, the extra requests that keep the 5-minute cache warm during such a pause.

At every setting measured, accuracy stayed within run-to-run noise, so in that test the choice was a matter of cost. The results are Anthropic-internal and directional, not guarantees. The developer should count the gaps between requests in real adoption chats, pick a duration from them, and measure on that workload.